**Once Legal Brain Agent has answered my research question, what can I do with the result without leaving Claude? I usually have to write something up for management afterwards.**

You can draft that write-up in Claude itself. The Claude marketplace listing for Legal Brain Agent, Bengo4.com's MCP server for Japanese legal research, says that users can create documents directly within Claude based on the agent's answers. Reports for executives are one of the examples it gives. The others are legal documents (法的書面), negotiation materials and internal regulations. The order of work is research first, with the agent returning answers that the listing says include citations, and drafting second, using those answers as the basis.